By accident, an engineer at a ski resort uploaded last season's expired lift-pass API key for Claude to use in Slack. The call that stored it succeeded anyway, and his deployment script marked the step as done.

A successful create call says nothing about whether the key works. The Claude Tag API (beta, Claude Enterprise organizations only) doesn't try a new Claude Tag Bundle credential's secret against the service, so the expired key went unnoticed.

The test is a real request. After adding the credential, wait about a minute. Then open a Slack channel where the Bundle is attached and ask Claude to use the service, for example by looking up one lift pass. The engineer can make that check the last step of his rollout.